**Q: US-only inference on Claude Enterprise costs 10% more than standard API rates on the newer models, correct?**

Correct. While the US-only inference setting is on, usage on Claude Opus 4.6, Claude Sonnet 4.6, and later models is billed at 1.1x standard API rates. The setting keeps inference on US servers across every Claude app, and Claude Enterprise organizations on usage-based plans can enable it themselves. As an illustration, usage on Claude Sonnet 4.6 that would come to $100 at standard API rates comes to $110 at the 1.1x rate. Organizations whose contract includes US-only terms, or that previously opted out of global routing, should confirm their pricing with their account team before changing the setting, as Anthropic advises.